After reorganizing folders in his team's copy of the Zoom plugin for Claude, Henrik wonders what housekeeping he owes the next person who opens it. He renamed two skills, and a major Zoom SDK update has also just come through.

The `general` skill's preflight runbook has a step called "Confirm Cleanup + Upgrade Posture" with three instructions. Stale route links are to be removed whenever skills are renamed or moved. References to `.env` keys are to stay centralized in the environment variable reference docs. Compatibility notes are to be refreshed after each major SDK/API update cycle.

For Henrik, that means deleting links that still use the two old skill names, checking that `.env` key references live in the environment variable reference docs, and updating the compatibility notes for the SDK release.